When a menu's heading already says "Agents", an entry beneath it can be short. A partner integrating Claude Managed Agents, which is in beta, might list its own agents under that heading next to one that references Claude. In that position, Anthropic's branding guidelines permit the entry to read simply "Claude". The permission is tied to the menu's "Agents" label.